**Tines' mission**

Tines, the workflow orchestration and automation platform, has a mission "to power the world's most important workflows," according to Stephen O'Brien, who leads its Product team. In Anthropic's case study on the company, O'Brien explained that this means helping teams across the full lifecycle of a workflow. Teams build and iterate workflows, run them operationally in the background, and monitor them over time to ensure things are healthy.